To read the prompt and the reply behind a message flagged in an Enterprise Frontier Safeguards (beta) Safety Case, a reviewer follows the `object_key` value in the Safety Case file. That key leads to a JSON object holding the message ID in `id`, the exchange in Messages API format in `request` and `response`, the time Anthropic recorded it in `request_time`, the sender in `organization_uuid` and `workspace_uuid`, the origin in `source`, and the format version in `schema_version`. Code that reads it has to accept a `null` `response`. This per-message object is called a Transcript.